Set `ANTHROPIC_CONFIG_DIR` to move the directory in which the Claude SDK looks for profiles, the named configuration files it shares with the `ant` CLI. The variable comes first in the lookup order:

1. `$ANTHROPIC_CONFIG_DIR`
2. `~/.config/anthropic` on Linux and macOS
3. `%APPDATA%\Anthropic` on Windows

The platform paths are the defaults used when the variable is not set.